**Q: What should I say to an end customer after we switch their profile to a new bucket with the data controls API? They'll want to tear the old one down.**

Tell them to leave it running. On Claude Models on Google Cloud (Google managed), the beta data controls API sets a customer-held key and bucket on a user profile for Enterprise Frontier Safeguards (EFS, in beta). Changing that setting doesn't release the resource. After you replace, remove, or turn off a key or bucket through the API, its holder must keep it working in Google Cloud, because Anthropic still needs it for the data already stored.

The holder here is your customer, so they need to hear this from you. The same message applies when the change involves their key.